A home-renovation estimator needs material prices gathered from many supplier sites and then one careful cost plan. The developer wants a small model for gathering and a large one for planning, but the script fails because the planner's setup names a helper that has not been created yet.

In Claude Managed Agents (beta), both are agents made with `client.beta.agents.create(...)` in the Python SDK. Create the worker first, because the lead's roster, its list of agents to delegate to, needs `worker.id`. The "Web researcher" runs on `claude-haiku-5-5`, and the "Research lead" that plans and synthesizes runs on `claude-opus-5-6`. The worker's tokens are billed at its own model's rates.

```python
worker = client.beta.agents.create(
    name="Web researcher", model="claude-haiku-5-5",
    system="Answer exactly the question you are given.",
    tools=[{"type": "agent_toolset_20260401",
            "default_config": {"enabled": False, "permission_policy": {"type": "auto"}},
            "configs": [{"name": n, "enabled": True} for n in ("read", "glob", "grep", "web_fetch", "web_search")]}],
)
lead = client.beta.agents.create(
    name="Research lead", model="claude-opus-5-6",
    system="Plan the work. Delegate reading-heavy questions to Web researcher.",
    tools=[{"type": "agent_toolset_20260401",
            "default_config": {"permission_policy": {"type": "auto"}},
            "configs": [{"name": n, "enabled": True} for n in ("web_fetch", "web_search")]}],
    multiagent={"type": "multiagent_20261001",
                "subagents": {"type": "enabled", "predefined_agents": [worker.id, {"type": "self"}]}},
)
```